To stop depending on a deprecated setting that Claude 4.7 and later models reject with a 400 error, rework the `thinking` value in your Messages API request. The budget field goes away, and the type changes, so `{"type": "enabled", "budget_tokens": 2048}` becomes `{"type": "adaptive"}`. You then pick an effort level, the control for reasoning depth and cost. Expect some behavior to differ afterward. These three changes make up the migration from extended thinking to adaptive thinking.